A small team making firmware-testing software wants its agent's tools to share one rule about approvals, with a tool or two configured differently. The C# developer has been sketching a settings dictionary of her own to track the general rule and the exceptions.

Claude Managed Agents (beta) already has that structure in its agent toolset. In the Anthropic C# SDK the type is `BetaManagedAgentsAgentToolset20260401Params`. `DefaultConfig` carries the toolset's default permission policy, and `Configs` is a list of settings for individual tools:

```csharp
using Anthropic.Models.Beta.Agents;

var toolset = new BetaManagedAgentsAgentToolset20260401Params
{
    DefaultConfig = new() { PermissionPolicy = new BetaManagedAgentsAutoPolicy() },
    Configs = [new BetaManagedAgentsWebSearchToolConfigParams { Enabled = false }],
};
```

Here the default is the `auto` policy, under which a call can pause for approval, and the per-tool entry switches web search off. She passes the result as `Tools = [toolset]` to `client.Beta.Agents.Create`.